**Code review: a tool handler for the Claude API (Python)**

The submitted code runs a function after Claude requests it. `tool_use` is the tool use block from Claude's response, and `messages` is the conversation list.

```python
result = get_current_datetime(tool_use.input)
messages.append({
    "role": "user",
    "content": [{
        "type": "tool_result",
        "tool_use_id": tool_use.id,
        "content": result,
        "is_error": False
    }]
})
```

**Line 1 needs a fix.** `tool_use.input` is a dictionary holding the arguments Claude chose for the call, and `get_current_datetime` expects keyword arguments. As written, the whole dictionary arrives as one positional value. Unpack it:

```python
result = get_current_datetime(**tool_use.input)
```

**The append has the right shape.** A message with role `"user"`, whose content list holds a block of type `"tool_result"` with `tool_use_id`, `content` and `is_error`, is the pattern for adding tool output to the conversation. Taking the ID from `tool_use.id` is also correct.

**`content` works here, but only because of this function.** The field must hold the tool's output serialized as a string. `get_current_datetime` already returns one, such as `"14:41:05"`. If this handler is reused for a tool that returns a number or another kind of object, convert the output to a string before placing it in the block.

**`is_error` should not be a constant.** False describes a successful run. When an error occurs during execution, the flag is set to True, so the handler needs a path that detects the failure and changes the value. Please add that path before merging.